**Q: Both my update and my delete on one domain entry come back with "the Bundle Domain is read-only". How do I get rid of it?**

Use claude.ai, where you can edit or remove the entry. That message goes with the code `domain_read_only` and status `400`, which the Claude Tag API (in beta for Claude Enterprise organizations only) returns when you try to update or delete a read-only entry. "Bundle Domain" is how the error messages refer to a domain entry in a Bundle, an entry that allows or blocks requests to hosts.

If you open claude.ai and the entry isn't listed there, ask your Anthropic account team.